A translation bureau's glossary agent has just had its terminology notes consolidated by Claude. The engineer now wants to fetch the rebuilt notes over plain HTTP and check them, and she wonders whether the beta header that started the job also covers reading the result.

The job was a dream, the research-preview feature of Claude Managed Agents that turns a memory store and past session transcripts into a new, reorganized memory store. Its output is an ordinary memory store, reviewed through the Memory Stores API, and memory store calls have a beta header of their own:

- Memory store calls: `agent-memory-2026-07-22`
- Dream endpoints: `dreaming-2026-04-21`
- Session calls: `managed-agents-2026-04-01`

She therefore sends `agent-memory-2026-07-22` when she reads, archives or deletes the output store. With the Claude SDK, the right header is set on each call automatically.